**How do I stop the action if my hook callback itself fails?**

My TypeScript Agent SDK hook checks tool calls, and if the check breaks I'd like the call blocked.

Use the `onFailure` field on `HookCallbackMatcher`, the object that holds your hook callbacks. It is optional and accepts two values, `"continue"` and `"block"`. Choosing `"block"` blocks the action when a callback fails:

```typescript
interface HookCallbackMatcher {
  matcher?: string;
  hooks: HookCallback[];
  timeout?: number;
  onFailure?: "continue" | "block";
}
```

Put `onFailure: "block"` next to the `hooks` array in the matcher object. It is a property of `HookCallbackMatcher`, not an argument of the `HookCallback` function.